**Is `revenue` a number or a string? Say so in the tool description**

Code that parses the result below relies on knowing that it is a list of objects, with `customer_id` as a string and `revenue` and `orders` as numbers:

```json
[{"customer_id": "C1", "revenue": 45000, "orders": 23}]
```

Spelling out structure and field types, using a machine-readable format, and dropping unneeded data to minimize processing overhead are the design practices for tools used in programmatic tool calling. In that Claude API feature (`code_execution_20260120` or later), Claude deserializes results in code.